**Worked example: which Claude Code settings does each member get?**

Consider a hypothetical organization on a Claude Enterprise plan that is preparing group-based Claude Code settings, in which each group has its own server-managed configuration. It has two groups and ranks them as follows:

1. Platform
2. Data

**A member of Data only.** Data is this person's highest-ranked group, so they get the Data configuration.

**A member of both Platform and Data.** Platform ranks higher, so this person gets the entire Platform configuration. Nothing from Data is added, because configurations from several groups don't merge. If Data's configuration contains a setting that Platform's leaves out, this member does not receive it through Data. Ranking Data first would give them the whole Data configuration instead.

**A member of neither group.** The outcome depends on the configuration named Everyone else. With one set, this person receives it. Without one, they have no server-managed settings.

**Model limits.** Suppose the Platform configuration includes model limits. For the members who get that configuration, the limits apply in local sessions only.

The organization does not have to work these cases out by hand. Setup begins in Claude Code managed settings, and before the switch to group-based configurations, the Check effective settings tool shows what a member would receive. Checking the member who is in both groups would show the effect of the ranking, and checking the ungrouped member would show what someone outside every group gets.